# Claude API ramp limits: questions for diagnosing your traffic

In the changelog entry "Claude API adds ramp limits," Anthropic said that the Claude API enforces ramp limits and that they were rolling out to Claude API organizations. A ramp limit caps the pace at which an organization's token usage on a model can grow. These questions help determine whether ramp limits apply to a workload and what to do when one is hit.

**Does the work run through the Message Batches API?**
If so, ramp limits do not apply to it. Anthropic states that the Message Batches API isn't subject to them.

**Is the usage made up of cache reads?**
Cache reads aren't counted toward ramp limits, so that portion of usage does not add to the growth that the limit caps.

**Did a Messages API request return a 429 `rate_limit_error`?**
Look at `error.details.error_code`. The value `ramp_limit_exceeded` identifies a ramp limit as the cause of the error.

**The code is `ramp_limit_exceeded`. What comes next?**
Anthropic advises three actions, in this order:

1. Wait for the number of seconds given in `retry-after`.
2. Keep traffic steady at the level where requests succeed.
3. Raise traffic gradually from there.

| Situation | Ramp limit treatment |
|---|---|
| Cache reads | Not counted |
| Message Batches API | Not subject to ramp limits |
| Messages API 429 caused by a ramp limit | Marked `ramp_limit_exceeded` in `error.details.error_code` |